`actor` is the grouping to switch to when a row's `tags.claude_apps` value (its chat and session tag) starts with `anthropic:unknown`. That text means that a member's Claude app sent a value matching none of the tag's values. In Claude Platform's Usage and Cost Analytics API (beta, header `analytics-usage-cost-2026-08-24`), send a follow-up request that filters by the text shown in the row and groups by `actor` in place of the tag. The result shows who to ask for the right value.